An on-call engineer at a parking app was paged in the last days of October 2025. The feature that summarized driver complaints failed on every call, and retrying did nothing. It was pinned to a Claude Sonnet 3.5 model. A second feature, for signage text, was pinned to Claude Sonnet 3.7.

Two different things happened on October 28, 2025. The Claude Sonnet 3.5 models were retired, which meant that all requests to them returned an error from then on. Their deprecation had been announced earlier, on August 13, 2025. Retries could not help, and the complaint summarizer had to move to another model; Claude Sonnet 4.5 had launched on September 29, 2025. For Claude Sonnet 3.7, the October 28 event was the announcement of its deprecation rather than its retirement, a signal to plan the signage feature's migration.